**Compaction came back fine, so my kept thinking must be valid too?**

Not necessarily. On Claude models with preserved thinking, the prefix check tests thinking blocks against the conversation that produced them. When a condition for kept thinking is broken, the Claude API still accepts the compaction block on later requests. The failure lands on the thinking in the kept turns (those after the block), on the first later request that sends it. An earlier failure is also possible: the compaction request runs the prefix check on whatever thinking blocks it carries, so a changed `system` or `tools`, or an edited message, can fail that request. The `prefix_mismatch_behavior` setting governs the outcome and needs the `thinking-binding-controls-2026-08-01` beta header. Compaction itself is in beta with `compact-2026-09-04`.